**I was reading about permission policies and saw HIPAA listed as not eligible. Is that just this one feature, or all of Claude Managed Agents?**

It is all of it. Claude Managed Agents, currently in beta, is not eligible for HIPAA, and that status extends to every Managed Agents sub-feature. Permission policies, which control whether agent, MCP and custom tool calls can run, are one such sub-feature and share the status. Choosing a stricter policy such as `always_ask`, where each call waits for your approval, changes when tools run but leaves HIPAA eligibility as it is. The endpoints concerned are `/v1/agents`, `/v1/sessions` and `/v1/environments`.